**Q: Our repo has a CLAUDE.md, some hooks and org-managed policies. I assume the Claude Security scan in GitHub Actions picks all of those up like a normal Claude Code session?**

That assumption is wrong for CI. A scan run by the Claude Security GitHub Action loads none of the repository's Claude Code settings, hooks, skills or MCP servers. It loads no `CLAUDE.md` file either, not even a managed one. Remote managed settings and policy limits also do not reach the scan.

This differs from running the Claude Security plugin locally in a Claude Code session, where the directory's `.claude/` settings, its hooks and its `CLAUDE.md` apply as they would in any other session. In the action, a deny rule that you want to keep has to be passed through the `claude_args` input.